**Lazy loading in custom skills**

Lazy loading is a performance strategy that the Claude Cookbook recommends for custom skills, the packages of organizational knowledge and workflows that you create for Claude. It means that a skill's files are referenced only when they are needed. The benefit the Cookbook attaches to it is reduced token usage. It appears alongside three other optimizations: minimal frontmatter, skill composition and caching.